The performance considerations in the Canopy build plan, a specification in Anthropic's archived riv2025-long-horizon-coding-agent-demo repository, list six measures. React Query provides caching, background refetching and optimistic updates. Large lists are paginated if needed. Very long backlogs are virtualized with react-window if they exceed 100 items. Search input is debounced by 200ms. Expensive calculations, with sprint velocity as the example, are memoized, and heavy components such as charts are lazy loaded.